One morning a print shop owner finds that one of her connected tools is not responding, and she wonders whether she can still get her list of people to phone. The answer depends on which tool is down.

The `call-list` skill in Anthropic's Small Business plugin treats each failure differently. If HubSpot is unreachable, it stops and tells the owner, because lead scoring requires CRM data. If Mail is unreachable, it skips the email-context pull and the follow-up drafts, notes "Mail not connected — email context and follow-up drafts skipped" in the output, and still runs calendar blocking. If Google Calendar is unreachable, it skips calendar blocking and notes that. Of these three, only a HubSpot outage ends the run.